What should a museum's communications officer call the set of instructions that keeps Claude's drafts in the house style? His first attempt is "Our Museum's Complete Style And Voice Helper v2," which has capitals, spaces and eight words.

Anthropic's guide to creating Skills, dated November 19, 2025, would have him shorten it. A skill is a set of custom instructions in a SKILL.md file, and the guide says its name should be straightforward, descriptive, short and clear, written in lowercase with hyphens. The two examples it gives are:

```
pdf-editor
brand-guidelines
```

The second one fits his case as it stands. The name deserves this care because, according to the guide, the name and the description are the only parts of SKILL.md that influence whether Claude calls the skill.